**Month-end problem: accounting sees our Claude Enterprise bill and asks which cost center owns each claude.ai project's share. What does Anthropic offer for that?**

Project tags were built for this question. A project tag is a label that your organization attaches to a claude.ai project, and it can reuse the codes that accounting already works with. You might set `cost_code` to `CC-4410` on every project that belongs to that cost center. Reports then group Claude Enterprise usage and cost by project tag, so each code shows its own total. Your systems can set the tags through the Admin API. The feature is in beta, under the header value `ce-project-tags-2026-10-09`, and it is for Claude Enterprise organizations.